Comparing the earliest snapshot with the latest shows which assets grew most and which declined, and that comparison is central to one checklist in the tres-report-analyzer skill of the TRES Finance plugin for Claude Code. Claude also notes the span of dates the snapshots cover, assets that entered or vanished along the way, how many Historical balances disagree with Running balances, and the top holdings and total fiat value as of the snapshot date. The checklist is for the Asset Balances - Archives report, coded `ARCHIVED_BALANCES`.